Never reuse a tag across builds of a Claude Enterprise MCP tunnel image that carries a forward proxy's certificate authority (CA); pick a new one every time, with `<chart-version>-1` as one possible form. The image also has to match the platform of your nodes or host, which replaces `linux/amd64`, and go to your own registry, which replaces `registry.example.corp`. These substitutions, plus the verified `<client-digest>`, go into `docker build` and `docker push`:

```bash
docker build --platform linux/amd64 --build-arg IMAGE=us-docker.pkg.dev/anthropic-public-registry/images/tunnel-client@<client-digest> \
  -t registry.example.corp/tunnel-client:<chart-version>-1 . &&
  docker push registry.example.corp/tunnel-client:<chart-version>-1
```